**Q: The Agent Platform upstream in my Claude apps gateway config has an empty `auth: {}`. I assumed a key goes there. Is it unfinished?**

The empty value is intentional. In `gateway.yaml`, an `upstreams` entry for Google Cloud's Agent Platform with `auth: {}` makes Claude apps gateway authenticate via Application Default Credentials from the runtime service account. In the Google Cloud example, that account holds `roles/aiplatform.user` and is attached on Cloud Run or bound through Workload Identity on GKE.

```yaml
upstreams:
  - provider: vertex
    region: <your-region>
    project_id: <your-project>
    auth: {}
```

The `region` field does need a decision from you. Set it to `global`, or to a region that offers every model your developers use.